A Claude Code plugin is a lightweight way to package and share customizations. As Anthropic described the format on October 9, 2025, a plugin can contain any combination of four things:

- Slash commands, which are custom shortcuts for frequently used operations
- Subagents, which are purpose-built agents for specialized development tasks
- MCP servers, which connect to tools and data sources through the Model Context Protocol
- Hooks, which customize Claude Code's behavior at key points in its workflow